The `/new-sdk-app` command in Anthropic's Agent SDK Development Plugin asks five questions while creating a Claude Agent SDK application. It asks for the language, TypeScript or Python. It asks for the project name, but only if none was provided. Next come the agent type (coding, business or custom) and the starting point (minimal, basic or a specific example). The last question covers tooling preferences: npm, yarn or pnpm, or else pip or poetry.